The `policy-drafting` skill in Anthropic's employment-legal plugin (anthropics/claude-for-legal) tells Claude to check `## Matter workspaces` in the practice-level CLAUDE.md. If `Enabled` is `✗`, the default for in-house users, only practice-level context applies. If workspaces are enabled and no matter is active, Claude is to ask the user to run `/employment-legal:matter-workspace switch <slug>` or say `practice-level`. It then loads the active matter's `matter.md` for context and overrides, and writes outputs to:

```
~/.claude/plugins/config/claude-for-legal/employment-legal/matters/<matter-slug>/
```

Another matter's files are off limits unless `Cross-matter context` is `on`.